**I've got delegation working for a Claude Managed Agents agent in Terraform. Now a workflow needs my researcher agent. Is that a new syntax to learn?**

The shape is the same, under a different setting. Inside the agent's `multiagent_20261001` object in the Anthropic Terraform provider, `subagents.enabled.predefined_agents` lists the agents that the agent can delegate to, and `workflows.enabled.predefined_agents` lists the agents that a workflow can use. Both follow the pattern `{ enabled = { predefined_agents = [...] } }`:

```hcl
multiagent = {
  multiagent_20261001 = {
    workflows = {
      enabled = {
        predefined_agents = [
          { agent = {
            id      = anthropic_beta_agent.researcher.id
            version = anthropic_beta_agent.researcher.version
          } }
        ]
      }
    }
  }
}
```

Written this way, the entry tracks the researcher, so an apply that changes that agent also updates the list. The `anthropic_beta_agent` type calls a beta API.